Last spring, someone at a genealogy website configured a sandbox for a record-transcription agent. A second agent, which drafts family-tree summaries, should now run on that same setup, and the developer's instinct is to describe the sandbox again in a new YAML file.

That would backfire. In Claude Managed Agents the sandbox configuration is called an environment, and it is reusable across agents. Handing `ant apply`, the command that syncs definition files, a newly written environment file creates a second environment. To reuse the first, the developer writes no environment file and names only the agent:

```sh
ant apply --dry-run -v agents/tree-summary.md
ant apply agents/tree-summary.md
```

The existing `env_...` ID then goes wherever an environment is named. In runtime code it is the `environment_id` passed to `sessions.create()`. If the agent runs on a schedule, it is the `environment_id` in the deployment file.